Something is flaky in Diego's pull request pipeline. The job runs Claude Code with `claude -p`, and now and then the first reply behaves as if the team's review plugin didn't exist. He has been rerunning the job by hand.

In a `-p` or CI run, Claude Code installs marketplaces (plugin catalogs) and their plugins in the background. The first turn can therefore begin before a plugin is in place. The environment variable `CLAUDE_CODE_SYNC_PLUGIN_INSTALL` addresses this. With the value `1`, the run holds its first query until the install has finished:

```bash
CLAUDE_CODE_SYNC_PLUGIN_INSTALL=1 claude -p "Review the changes on this branch"
```

Diego sets the variable in the CI job's environment so that each run waits for the install.